Master-switch shadowing, a pattern checked by the Configuration Interaction Audit in the Claude Security plugin for Claude Code, occurs when a broad "off" option silently neuters a narrow "on" option that the operator believes is active. Documentation decides how it is handled. If the master switch is documented to have that reach, the combination counts as known. If it is not, the audit reports it under class 2, the class for inconsistent combinations.